# Lecture notes: deriving the seeding rules from the session lifecycle

The rules for seeding a Claude Managed Agents session (beta, header `managed-agents-2026-04-01`) are easier to retain once they are tied to the lifecycle. A session, meaning an agent instance within an environment, normally comes to life in two steps. The first step creates it, as in this Python call:

```python
session = client.beta.sessions.create(
    agent=agent.id,
    environment_id=environment.id,
)
```

Nothing has been asked of the agent yet. The second step, sending a user event, is what starts the work. The `initial_events` array folds that second step into the first.

**Equivalence.** Seeded events are treated exactly as though each had been posted to the send events endpoint immediately after creation. The endpoint's per-event content rules carry over. The server assigns each event an ID, and it validates and persists them in list order before returning the create response.

**Timing.** At the moment of creation no agent turn exists. That explains four of the refusals. `user.tool_confirmation`, `user.tool_result` and `user.custom_tool_result` respond to a turn, and there is none to respond to. `user.interrupt` stops a turn, and there is none to stop. `system.message` is also refused. The two accepted types are `user.message` and `user.define_outcome`.

**Atomicity.** The events and the session succeed or fail together. Suppose a list contains nine valid messages followed by one `user.interrupt`. The outcome is a rejected request and no session at all, rather than a session holding the nine good events.